**Q: I'm a clinical researcher and have barely touched AI tools. I assumed Claude Academy's science course was meant for bioinformatics people who already code. Is it over my head?**

No, you are part of its intended audience. AI Fluency for Scientists (beta), the Claude Academy course you are thinking of, is written for working scientists in the life sciences, whether their work is bench, computational or clinical. Computational scientists are one of the three groups, and clinical researchers like you are another.

The course requires no AI experience. Its 40 lessons take 2 to 7 minutes each, and most of them are hands-on exercises in Claude, so you pick up the practice by doing it.